When Claude's code run fails inside a library's circulation-report tool, the on-call engineer sees an alert that says only "something went wrong". The Go service should name the reason.

Code execution result blocks in the Anthropic Go SDK report a failure through `b.Content.ErrorCode`. Because `b.Content` is a union, its `Type` decides when to read that field. On a `BashCodeExecutionToolResultBlock`, any type other than `"bash_code_execution_result"` calls for it. On a `CodeExecutionToolResultBlock`, two types are results, `"code_execution_result"` and `"encrypted_code_execution_result"`, and the error code applies when the type is neither.

```go
switch b := block.AsAny().(type) { // block comes from response.Content
case anthropic.BashCodeExecutionToolResultBlock:
    if b.Content.Type != "bash_code_execution_result" {
        fmt.Println("error:", b.Content.ErrorCode)
    }
case anthropic.CodeExecutionToolResultBlock:
    switch b.Content.Type {
    case "code_execution_result", "encrypted_code_execution_result":
        fmt.Println("exit:", b.Content.ReturnCode)
    default:
        fmt.Println("error:", b.Content.ErrorCode)
    }
}
```

Listing the encrypted type keeps it out of the alert. Such a result lacks readable stdout, but it still carries a return code and stderr.